Cryptographic use of your KMS key on Claude Platform on AWS passes two checks in the sample policy for customer-managed encryption keys (CMEK). A `StringEquals` test compares `kms:EncryptionContext:anthropic:compartment_uuid` with an array of workspace compartment IDs. An `ArnLike` test compares `aws:SourceArn` with `arn:aws:aws-external-anthropic:*:<AWS_ACCOUNT_ID>:workspace/*`. These checks govern the actions `["kms:Encrypt", "kms:Decrypt", "kms:GenerateDataKey"]`, and the statement holding them has the `Sid` `AllowClaudePlatformOnAWSCrypto`.